Microsoft Conditional Access, Entra's system of sign-in policies, applies to Claude's Microsoft 365 connector, though not always as it does for someone working directly in Microsoft 365. Entra evaluates the policies against a member's sign-in when they connect a work or school account. Claude's servers make every request after that. In Anthropic's testing, Entra evaluates these later requests as coming from Anthropic's outbound IP addresses; they identify the member and carry the device recorded at connection, not the member's current device or network.